**I assumed our self-hosted Claude Managed Agents server only knows the models that shipped with its release. We're on Amazon Bedrock, so do I have to register each newer model by hand?**

Usually not. When the server's `inference.provider` setting is `bedrock`, the server finds a model that's newer than its release in the provider's model list, so there's normally nothing to configure. The same holds for `anthropic`, the default value, which sends model calls to the Claude API. Your agent keeps naming the model by its Claude API ID.

The word "usually" matters. If the server hasn't found the model, saving the agent fails with `model is not supported`. In that case, check whether the server can read the model list and whether Amazon Bedrock lists the model under another ID.